The "impossible vs. tedious" test is the check that Anthropic's "Zero Trust for AI Agents" guide applies to an agent's blast radius, meaning what could go wrong if the agent or system were compromised. The effective blast radius is identified once approved actions, prohibited actions, escalation triggers and scope limits are in place. Under the test, a containment plan that relies on friction should be assumed to fail. If the risk level is still unacceptable, the earlier settings are adjusted to restrict the agent further.